**"Reason carefully" at the top of every logistics prompt**

To get better container-loading plans, a freight startup opens each prompt with a plea that Claude work the problem through before answering. A new hire asks whether the Claude API has a real setting for this.

It does. The feature is thinking, and the request field that configures it is named `thinking`. The field accepts more than one value, and what happens with each value is specified separately for each Claude model. The startup should therefore begin from the model it calls, look up what that model does with each `thinking` value in the Thinking configuration reference on Claude Platform, and set the field accordingly. If the planner later moves to a different model, the value needs checking again, since its treatment on the first model doesn't establish its treatment on the second.